**Q: What's `custom_id` for in a Claude batch? Looks like busywork.**

It is the label that connects an outcome to the request that produced it. You set `custom_id` on each request in a Message Batches API batch, for example `"request-1"` and `"request-2"`, and the same string comes back as `result.custom_id` when you iterate the results with the Anthropic Python SDK:

```python
prompts = {
    "request-1": "Summarize climate change impacts",
    "request-2": "Explain quantum computing basics",
}

for result in client.messages.batches.results(message_batch.id):
    print(prompts[result.custom_id], "->", result.result.type)
```

You can read `result.custom_id` whatever the outcome, so it also identifies which request errored, was canceled or expired. Keying your inputs by the same strings, as the dictionary above does, makes the lookup a single step.